**Q: I told my team that once our authorization server is connected in Claude Tag, they can DM @Claude and have it query our internal APIs privately. Was I right?**

No, that won't work. Claude Tag's federated connections, authorization server connections included, function only in agent sessions, such as a Slack channel. An agent is Claude's identity in one Slack channel, and the identity token sent to your authorization server names your organization and that agent.

A direct message with `@Claude` is a personal session, which runs under a person's own account, and federated connections aren't usable there. An attempt comes back as HTTP 403 with a reason starting `request blocked: federated connections work only in agent sessions`. Point your team to a Slack channel where the connection applies instead.